**Keeping one file out of reach**

Sam inherited a repository with a file of puzzle answers for an escape-room booking site, and he wants Claude Code never to open it while working on the puzzle pages. His terminal session runs commands without asking him, and he assumes the built-in screening will cover this file.

That screening is auto mode's classifier. Auto mode lets commands run without approval for each one, and new terminal and VS Code sessions start in it. For controlling what Claude Code can touch, the classifier is non-deterministic: it makes a judgment.

Deny rules and managed settings are the deterministic controls here, configured by a person and applied by Claude Code instead of the model. No default can know that Sam's file is off limits, so he should add a deny rule that covers it.